Election week multiplied the sessions that a regional newspaper's headline and fact-sheet agents produced. By afternoon, the session-review page on its self-hosted Managed Agents server showed **Couldn't check any sessions** along with a notice about a limit.

The notice is "Risk detection limit reached". Risk detection, which reviews agent sessions and flags high-risk ones, has a daily spend limit, and the server has reached it. The limit resets at 12:00 AM UTC. After the reset, click **Run check**, or wait for the daily check.

A check that reaches the spend limit sends no email about flagged sessions, so a quiet inbox that day proves little. To stay under the limit on busy days, an administrator can select fewer agents.